**Our agent runs in a single container with its API tokens. If we add strong guardrails, that's as secure as splitting things up, isn't it?**

Not in the view of Anthropic's Applied AI team. When everything runs in one container, the code Claude generates sits right next to the credentials. A prompt injection could then leak a token by convincing the model to read its own environment.

The team acknowledges that robust guardrails inside that same container can protect against this. It describes a decoupled architecture as much more secure, though, because credentials stay out of the sandbox entirely. Claude Managed Agents is built this way: the harness that calls Claude runs separately from the sandbox where code executes, and tokens are kept outside that sandbox.